A continuous-improvement engineer is asking her plant's IT group for a recurring data file, but she doesn't know who there will actually run it, so she is tempted to leave that line empty. The custom-connector skill in Anthropic's Claude for Manufacturing plugin has a rule for this at Tier 7 of its access ladder, the scheduled export contract. It tells Claude that the export request names the owner as a role, such as "your ERP administrator", even when the person is unknown. The reason is that exports stop running silently, and a spec whose owner line is blank has no one to call when the folder stops getting newer. With a role written in, the engineer has someone to contact when the files stop arriving, without first needing a person's name.